In the `computer_toolset_20260801` toolset shape, every computer action is exposed as its own member tool that the model invokes by name. A project that supports this shape, and that supplies the environment and tools Claude needs to control a desktop computer, is available in the anthropics/claude-quickstarts repository on GitHub. Claude Quickstarts calls that project the Computer Use Demo.